**Three separate credentials in an MCP tunnel deployment**

Traffic from Claude to a private MCP server can depend on three credentials when it passes through an MCP tunnel (research preview on Claude Platform). Each has its own job, and none replaces another.

The first is the *tunnel token*. Creating a tunnel in the Claude Console produces no connectivity; nothing flows until the tunnel stack, the software you run inside your network, is up and has dialed in with this token. Docker Compose runs the stack on one host and Helm runs it on a Kubernetes cluster. Either option works with programmatic access, in which the stack fetches the token itself, or with the manual flow. The token appears in the **Connection** section of the tunnel's detail page, together with the assigned domain, which looks like `abcd1234.tunnel.anthropic.com`. The routes of the stack's proxy are subdomains of that domain.

The second is the *CA certificate*, managed in the **Certificates** section of the same page. Anthropic checks the inner TLS connection to your proxy against the CAs registered on the tunnel. Without an active one, the tunnel accepts no connections and is absent from the agent MCP server picker.

The third is the *upstream credential*. The tunnel transports requests to the MCP server without authenticating to it. When the server demands OAuth or a bearer token, a Claude Managed Agents session needs that credential in a vault. In the Create session dialog box, click **Connect** on the MCP server card and save one. A card that reads **Needs vault** calls for adding a vault under **Credential vaults** with a credential for the **Resolves to** URL. For a server that requires no authentication, both labels can be ignored.